**Spend caps and spend limits in Linked billing, side by side**

Linked billing (Claude Platform OAuth, beta) lets an app's operator charge Claude API requests to a customer's organization. For such a request, the spend controls sort as follows:

| Control | Applies |
| --- | --- |
| Spend cap that the customer set for the app | Yes |
| Monthly spend limit of the customer's organization | Yes |
| Monthly spend cap of the operator's usage tier | Yes |
| Spend limits that the operator set for its organization and workspaces | No |